A plant nursery that ships seedlings has a category for order status, yet some messages that belong there end up elsewhere because they never ask a question. Its developer classifies tickets through the Claude API with the Python SDK and `claude-haiku-5-5`.

This is the implicit-request edge case. Customers often express needs indirectly, and Claude might misread the intent, meaning the need behind the message. A sentence such as "I've been waiting for my package for over two weeks now" might be a request for order status. The solution is to give Claude real customer examples of these requests, along with the underlying intent of each. The developer can pull them from the nursery's past tickets and add them to the prompt text:

```python
implicit_examples = """
Ticket: I've been waiting for my package for over two weeks now
Intent: Order Status
"""
```